**`tool_choice` options that work on Claude Fable 5.2**

`tool_choice` can't be `any` or `tool` on Claude Fable 5.2, since both forced values produce a 400 error. There are two substitutes. One sets `tool_choice` to `auto`, states explicitly in an instruction that the tool should be called, and marks the tools `strict: true`. The other replaces the forced call with JSON outputs (`output_config.format`). Organizations with customer-managed encryption keys get neither strict tool use nor JSON outputs on this model, which leaves them `auto`, the instruction, and validation of the tool input in their own code.